Rafael maintains a Zoom Team Chat bot for a call centre. In busy minutes Zoom refuses some requests with "Rate limit exceeded", and he wants the bot to wait and try again.

The Team Chat troubleshooting guide in the partner-built Zoom plugin for Claude (anthropics/knowledge-work-plugins) recommends exponential backoff, in which each wait is double the previous one:

```javascript
async function retryWithBackoff(fn, maxRetries = 3) {
  for (let i = 0; i < maxRetries; i++) {
    try {
      return await fn();
    } catch (error) {
      if (error.status === 429) {
        const delay = Math.pow(2, i) * 1000;
        await new Promise(resolve => setTimeout(resolve, delay));
      } else {
        throw error;
      }
    }
  }
  throw new Error('Max retries exceeded');
}
```

Only status 429 triggers a wait, which lasts `Math.pow(2, i) * 1000` milliseconds. Any other error is rethrown immediately. Once the retries run out (three by default), the function throws 'Max retries exceeded'.